Marta runs a remote service that renders architectural walkthroughs, and she exposes it to Claude Code through an MCP (Model Context Protocol) server. A render is slow, so her server answers the tool call with an MCP task: a handle that Claude Code polls until the work finishes. To save storage, she deletes each result a minute after completion. A colleague starts a render, exits Claude Code for lunch, resumes the session afterward, and never sees the output.

The cleanup is too aggressive. A person can exit while a remote server's task is running and resume the session later, and Claude then receives the result only if the server still knows the task. Marta should hold on to a finished task's result for at least one hour, and for longer if her service can manage it.